"Best Practices for Government: Cyber Defense and Incident Response with Claude" is a webinar Anthropic scheduled for January 27, 2027, about using Claude in security operations. Anthropic announced that it would offer actionable takeaways for a security team's first 30 days, and said those takeaways would include what to measure.